The command-center rules of the Claude for Manufacturing plugin cover requests for things the plugin never does: posting to a channel, sending mail, closing a ticket or updating a record. The skill hands over ready-to-use text and says plainly that the user performs the action, as in "I don't post to Teams. Here's the text to paste." A draft, such as a close-out note, is produced and labelled as a draft. The skill never offers to act "once X is confirmed," since that promises a capability that does not exist.